**Letting an MCP client ask for a scope it lacks**

A client that holds a valid token without the needed scope can request that scope once it receives a `403` challenge from the Model Context Protocol (MCP) server. Turning the token down at the verification step prevents this, because a rejected token yields a `401`. When validating through token introspection (asking the authorization server about the token), accept a token that passes the other checks and hand its `scope` values to the MCP SDK, which sends the `403` itself.